Some `tools/call` failures in Model Context Protocol (MCP) version 2026-07-28 do not come from a tool: the server cannot find the requested tool, the server does not support tool calls, or another exceptional condition arises. A `CallToolResult` with `isError: true` is meant for errors that the tool itself produces, so it is the wrong vehicle here. The server should answer these failures with an MCP error response.